**`curl` works from the sandbox but `gradle build` can't fetch dependencies, even though the repository host is on our allowed list. Why the difference? We self-host Claude Managed Agents with the egress gateway on.**

The cause is how each program finds the proxy. With the gateway on, a sandbox's only path to the internet runs through it, and sandboxes locate it through `HTTPS_PROXY` and related environment variables. A program has to read those variables to use the gateway.

Java tools such as Gradle and Maven don't read them, so they reach nothing at all from the sandbox. Adding more names to `egress.allowed_hostnames` won't fix that, because the list only controls which hosts the gateway connects to. This is a known limit of the egress gateway for programs that ignore proxy variables.